`cold-start-interview` is the about-you interview and materials intake in Law Student, a plugin in the Claude marketplace. The interview covers the student's classes, bar jurisdiction and learning style, which the plugin frames as drill-me vs explain-to-me. The intake covers past outlines, graded essays, old exams, MBE sets (Multistate Bar Examination question sets), syllabi and papers.